**Keeping a default catalog without blocking one-off runs**

A shell can export a default catalog of Model Context Protocol servers and still test a server named on the spot. When an MCP Inspector CLI run supplies an ad-hoc target, like the stdio command below, or passes a `--config` file, the exported default is not used. It applies only if both are absent. The environment variable that behaves this way is `MCP_CATALOG_PATH`.

```bash
mcp-inspector --cli node build/index.js --method tools/list
```